# Incident review: a slow night with no record of our Claude calls

**Summary.** Our Rust worker fell behind overnight, and the on-call engineer could not tell what its Claude API calls had returned. The worker uses the Anthropic Rust SDK (in beta) and had none of the SDK's observability options set up.

**Gap 1: no logs.** The SDK logs through the `tracing` crate, but the worker never installed a subscriber to receive the events. To see each request and response, add one, such as `tracing_subscriber::fmt::init()`, and start the process with `RUST_LOG=anthropic=debug`.

**Gap 2: no spans.** The service already registers an OpenTelemetry tracer provider, yet the `opentelemetry-0_33` Cargo feature was off. With the feature on, the SDK emits a span for each request to the provider that the application registers.

**Gap 3: no status line of our own.** Middleware is code that the SDK runs around each request. A function built with `middleware::from_fn` passes the request onward with `next.run(request)` and can look at the response before returning it. It is registered on the client builder:

```rust
let log = middleware::from_fn(async |request, next| {
    let response = next.run(request).await?;
    println!("{}", response.status());
    Ok(response)
});
let client = ClientBuilder::from_env().middleware(log).build()?;
```

**Gap 4: headers were out of reach.** The job code read only the message. Adding `with_response()` to a call returns the status, the headers and the body together:

```rust
let response = client.messages().create(params).with_response().await?;
println!("{} {:?}", response.status(), response.headers());
println!("{}", response.into_body().text());
```

**Actions.** Install the subscriber, enable the feature, register the middleware, and use `with_response()` in the job that needs headers.